**Questions and answers: evaluating a yes/no classifier on the Claude API**

These questions concern an application that uses the Claude API to label product listings as "mispriced" or "fine". Its eval is a set of listings, each paired with a gold label (the answer treated as correct).

*Why isn't one accuracy figure enough?*
Accuracy means little until the label distribution is known. Count the labels first and report the majority-class baseline, which is the score earned by always predicting the most common label, alongside the model scores. If nine listings in ten are "fine", that baseline is 90%, and a model score has to be read against it.

*What should be reported instead?*
When a classification eval contains both positives and negatives, prefer precision, recall and specificity to accuracy alone. Precision is the share of flagged listings that are truly mispriced, recall is the share of mispriced listings that get flagged, and specificity is the share of fine listings that are left alone.

*Do the cases need to look like real listings?*
Yes, the cases should match production traffic. Take a handful and compare them with what the application actually receives. If there is an obvious divergence, such as eval listings that are short and tidy while real ones are long and messy, name it up front so that readers can judge how far the results transfer.

*Can gold labels that were once right become wrong?*
They can whenever cases reference live facts, and prices are one such fact, along with dates, API responses and library versions. Find out when the gold answers were last verified. Against a stale answer key, a model answer that is correct today gets marked wrong.